A warehouse inventory tool written in Rust reuses a JSON schema from another team. That schema includes rules such as `minimum` on quantity fields, and the developer would prefer not to edit them out by hand whenever the file changes.

Structured outputs on the Claude API make Claude's response follow a JSON schema, but some constraints, `minimum` among them, are not supported, and unsupported features return a 400 error. The Claude Rust SDK offers `anthropic::json_schema::transform()` for this case. Passing a raw schema through it before sending moves the constraints that the API does not support into field descriptions.

The transform is a step the developer adds while preparing the schema for the request's output format. Two other preparation rules apply to raw schemas: set `additionalProperties` to `false` on every object, and remove keywords that aren't part of JSON Schema, such as OpenAPI's `nullable`.